**Making a Claude-built comparison deck defensible and in your own words**

A sales deck has to hold up when a customer is in the room, and its winning claims should sound like your company. For the first goal, have Claude Cowork compare against material that prospects already see, which means the competitor's public pricing pages and datasheets. For the second, supply your positioning doc, so the rows marked "where we win" are phrased in your terms instead of adopting the way the competitor frames things.